**File size limit in a Cowork project**

The file size limit for reading in a Cowork project is 50 MB per file. A Cowork project groups the local folders, standing instructions, links and memory for a recurring area of work, and Claude reads individual files in it up to that size. The figure applies to each file individually.